**`/usage-credits` for Claude apps gateway users**

`/usage-credits` is a Claude Code terminal command for asking a Claude apps gateway admin to raise your spend limit. Claude Code 2.1.361, released January 6, 2027, added it in the terminal for this purpose. The command makes a request, and the gateway admin is the person being asked for the higher limit.

```
/usage-credits
```